**Q: My upload handlers already catch exceptions. Does listing tools need any special error handling on an MCP server that does file transfers with Claude?**

Yes. Anthropic's TypeScript and Python upload samples convert unexpected exceptions only in the handlers for an upload's first and second calls. The handler for `tools/list`, named `listTools` in TypeScript and `list_tools` in Python, is yours to protect. Catch exceptions inside it and throw error `-32603` with a message that you write yourself. In Python, raise that error with `from None`.

If you skip this, an exception's text can reach Claude or your logs, along with any URL that the text contains. File transfers for Claude connectors use the experimental File Uploads and Downloads extension (`io.modelcontextprotocol/files`), so expect breaking changes.